**Q: UK regulators in reg-feed-watcher. ICO, FCA. Feed URLs?**

For the ICO, the Regulatory Source Catalog in Anthropic's claude-for-legal regulatory-legal plugin points to `https://ico.org.uk/global/rss-feeds/`, which has multiple RSS feeds, with separate ones for news, enforcement actions and the blog. It covers enforcement, guidance, news and consultations.

For the FCA, which covers UK financial services rules, enforcement and warnings, the catalog gives `https://www.fca.org.uk/news/rss.xml` but marks it "verify". Its note explains that email alerts, at `fca.org.uk/newsletters-emails-sign-up`, are the supported channel and that RSS was historically offered. Neither regulator needs authentication for the reg-feed-watcher skill, and the catalog's URLs were verified as of May 2026.